**Q: Has the open-and-save-as-new routine in Claude for Manufacturing actually been tried against Fusion?**

Not the key calls, by the plugin's own statement. The reference file `adapt-prior-model.md` says the open, save-as-new and untouched-check calls "have not been run through the connector in this repo, for either caller." The two callers are the `design-space-explore` skill and path B of `rfq-to-quote`, which adapts a prior part's model for a quote line.

The file gives Claude two instructions as a result. It should say so where a run depends on those calls, and it must not report the prior model as untouched without the step 7 read, which compares the model's version number with the one recorded at step 1.